A go/no-go message in the release channel can follow every deploy when the CD pipeline posts to Claude Code, which smoke-checks the new build and searches error logs for regressions. Likewise, a report sent from a docs feedback widget or internal dashboard can lead to a drafted change, written in a session opened against the repo with the issue in context. Anthropic listed these as deploy verification and feedback resolution, two early-user patterns for API routines in Claude Code, in its April 14, 2026 launch post.